When a third-party service receives a literal placeholder string instead of an API key from a Claude Managed Agents (beta) session, two settings on the vault's `environment_variable` credential need checking. The destination may be missing from `allowed_hosts` in the credential's `networking`. Alternatively, the client may have put the value in a part of the request, header or body, where substitution is off, in which case the placeholder passes through without being replaced or removed. That second cause is governed by `injection_location`.